A maintainer of a large open-source library changed three functions this afternoon. He would like those functions cleaned up, but he is wary of any tool that might rewrite the whole repository and leave him with hundreds of changed files to review.

The scope of Code Simplifier, a plugin in the Claude plugin marketplace, fits his concern. According to its listing, this autonomous agent focuses on recently modified code sections and makes targeted improvements there, while preserving all original functionality and behavior. For the maintainer, the recently modified code is the three functions he edited.

The listing also says the agent works proactively on recently modified code, which means it turns to those changes on its own initiative. He does not have to request each cleanup, although he can still ask the agent directly to review specific files or code sections.